Ingrid supports a fleet of Windows laptops at an engineering firm. She put `wslInheritsWindowsSettings` and `policyHelper` into the company's Claude Code policy in the claude.ai console, saved it, and saw no effect on any machine a day later.

Those keys are in the wrong place. Both are examples of settings restricted to OS-level policy sources, and Claude Code server-managed settings, the Team and Enterprise feature that delivers policy from Anthropic's servers, don't honor them. Ingrid needs to deploy them through MDM (mobile device management) or a system `managed-settings.json` file instead.

Moving `policyHelper` comes with a further condition. It runs only when its source is the one selected under precedence within the managed tier. Server-managed settings rank above endpoint-managed ones there, and by default Claude Code selects one managed source by rank. Running `/status` on a laptop shows Ingrid which managed source is active.